The policy-starter skill in Anthropic's ai-governance-legal plugin includes a research step before it drafts an AI usage policy. It tells Claude to run a web search for the current published model policies and guidance that fit the deployment context. The listed places to look are the ABA, state bars, ILTA, CLOC, NIST, peer-firm or peer-company policies, current state AI laws, the EU AI Act, and sector regulators as applicable. The plugin sits in the claude-for-legal GitHub repository.